**Haiku 4.5, extended thinking enabled, and it only reasons at the start of the turn. Missing something?**

Probably the beta header. Interleaved thinking, which is reasoning between tool calls, needs a beta when you use extended thinking. On the Messages API the header is:

```text
interleaved-thinking-2025-05-14
```

That header applies to two models, Claude Haiku 4.5 and Claude Opus 4.5. For both, extended thinking together with the beta is the only route to interleaving. Without interleaved thinking, Claude thinks a single time, as its turn begins, which matches what you see.

Be aware that extended thinking is deprecated. On models such as Claude Haiku 5.5, interleaved thinking has available status in the Messages API, arrives as part of adaptive thinking, and is on by default.